**Bulk processing of multilingual reports with tracing**

A company has a backlog of PDF reports and chart images in several languages and wants Claude to process them in bulk, cite its sources and leave traces for debugging. Batch processing, PDF support, vision (images), multilingual support and citations cover the workload, and OpenTelemetry supplies API tracing and SDK tracing. Search results, data residency and both pre-built and custom Agent Skills are further options. Every one of these is supported on Claude Models on Google Cloud (Anthropic managed), the Claude API reached through a Google Cloud project.